A controller at an online bootcamp needs a full-year forecast of video use in February and asks how far to trust it. The partner-built Zoom plugin in anthropics/knowledge-work-plugins includes `projectAnnualUsage(ytdMinutes, currentMonth)` in its "Minutes Calculation for Billing" guide. It adds the year-to-date minutes to the monthly average multiplied by the months remaining, which is 12 minus the current month.

```javascript
const monthsRemaining = 12 - currentMonth;
const monthlyAverage = ytdMinutes / currentMonth;
const projectedRemaining = monthlyAverage * monthsRemaining;
const projectedAnnual = ytdMinutes + projectedRemaining;
```

The result carries a label that depends only on the month:

```javascript
confidence: currentMonth >= 6 ? 'high' : currentMonth >= 3 ? 'medium' : 'low'
```

Confidence is `'high'` from month 6, `'medium'` from month 3 and `'low'` before month 3. With 8,000 minutes in month 2, the average is 4,000 and the projection is 48,000 minutes, labeled `'low'`. A `projectedAnnualCost` comes from `estimateMonthlyCost`, which uses example rates.